# Requirements brief for a security vendor operating our verdict endpoint

**Scope.** The vendor runs the AI security server that Inference hooks call for our Claude Enterprise organization. Claude waits for the server's allow or deny verdict before processing an inspected request.

**R1. Treat availability as user-facing.**
*Rationale:* We use **Block the request** for **Failure handling**. If sustained server failures trip the circuit breaker, Anthropic stops calling the server for prompts, tool calls and files alike, that setting then governs every inspected request, and our users stay blocked until the breaker resets.

**R2. Accept the full request size, or tell us the ceiling.**
*Rationale:* We run file checks (beta) with **Send file content** on. When a server refuses large request bodies, repeated big uploads can trip the breaker. Prompts and files then fail or pass uninspected according to **Failure handling**, which in our case means that they fail. If the server can't take the full size, we will reduce **Largest file size (MB)** so that file frames fit under the vendor's limit.

**R3. Handle signing secret switchover.**
*Rationale:* A rotation takes effect at once. There is no overlap period, and a request is never signed with both the old and the new secret. Even so, requests bearing the previous secret's signature may reach the server briefly afterward, and the vendor's verification must account for them.

**R4. Alert on breaker trips from existing monitoring.**
*Rationale:* The vendor's SIEM ingests our Activity Feed and should fire on this activity:

```
inference_hooks_circuit_breaker_tripped
```

*Our obligation:* keep the Compliance API enabled, because the activity isn't recorded otherwise. Our administrators are separately told of trips through the claude.ai notification center.